**Could fast mode on a smaller Claude model come in under our cost limit? I'd written fast mode off as too pricey to test.**

It could, and that possibility is enough to test it. When fast mode is paired with savings that could keep total cost per task within your limit, such as a smaller model, it becomes a fourth axis of the latency sweep alongside model, effort and thinking. It is also an axis where the cost limit admits it outright, or where the user asked what it buys.

Otherwise, with no promising pairing, fast mode isn't run. The options table lists it as "not tried: above your cost limit", with its price taken from the current Fast Mode documentation.